**Where Remote Control, `/background` and `/fork` were extended**

Remote Control, the `/background` command and the `/fork` command all reached one more part of Claude Code on December 7, 2026. Version 2.1.339 brought the three over together in a single addition, and `claude --version` reports whether an installation is that recent. The mode that received them was Code Mode.